Hana's Model Context Protocol (MCP) SDK has matured over the past year, and she wants it formally recognized at a higher support level. Editing the label in her README will not accomplish that.

SEP-1730, the MCP SDK tiering proposal created on 2025-10-29, sets out a five-step tier advancement process:

1. **Self-assessment:** maintainers evaluate their SDK against the tier criteria.
2. **Application:** they submit a tier advancement request with evidence.
3. **Review:** the community has a two-week review period.
4. **Validation:** automated conformance testing and GitHub statistics on issues are checked.
5. **Decision:** the MCP maintainers assign the tier.

Hana handles the first two steps herself and should allow two weeks for the review. SEP-1730 has Final status and preserves the design as accepted, so the current MCP specification and its changelog are authoritative for anything changed since.